`Permissions` is one of the sections that the Claude Code shell command `claude plugin details` prints. It covers three things: the tools that the plugin's skills and commands pre-approve, the shell commands those skills and commands run, and hook commands. Two conditions apply to this section: it requires Claude Code v2.1.349 or later, and it requires feature-flag fetching.